A dashboard that groups declined requests by policy category needs a field to group on. The Claude Messages API supplies one in its refusal responses, which are recognized by a `stop_reason` of `"refusal"`. It makes no difference which model handled the request, as every model includes the information. The category that triggered the refusal is found in the response's `stop_details` object.